**Q: Capital IQ already has a perfectly good company description. Can't the S&P Global tear-sheet skill just drop that into the document?**

It can't. Content Quality Rule 11 of the tear-sheet skill treats the S&P Capital IQ (CIQ) company summary as "an input, not an output" and says never to paste it verbatim into any tear sheet. Claude is instead told to rewrite every narrative section for the reader at hand. Equity research gets a concise, thesis-oriented description. Investment banking (IB) gets pitchbook prose. Corporate development (Corp Dev) gets a product-focused account, and sales/business development (Sales/BD) gets plain language. One company profiled for all four audiences should therefore end up with four different descriptions, all built from the same CIQ summary.